**Preparing employees as an obligation**

"I believe we owe it to our people to prepare them to thrive in this new era of how work gets done." That statement closed a "Voice of the CEO" interview that Anthropic held with Wain Kellum, chief executive of the digital asset management company Canto, which runs its own agents on Claude. Kellum paired it with two continuing goals: greater quality and autonomy in Canto's AI-assisted areas, and ongoing teaching so every employee becomes a better builder and can future-proof themselves.